**Shortest Python to print each outcome's verdict for a session?**

I have a `session` object from Claude Managed Agents and just want IDs and results in my terminal.

**Answer:** Fetch the session again with the Anthropic Python SDK and loop over `outcome_evaluations`. Managed Agents is in beta, so the call sits under `client.beta`:

```python
from anthropic import Anthropic

client = Anthropic()

session = client.beta.sessions.retrieve(session.id)

for outcome in session.outcome_evaluations:
    print(f"{outcome.outcome_id}: {outcome.result}")
```

For an outcome (a goal graded against a rubric) that has met its criteria, the output is a line like `outc_01a...: satisfied`. If you see `pending`, `running` or `evaluating` instead, the evaluation has not completed, and you can run the retrieve call again later.